**Q: We don't want our Anthropic organization ID hardcoded in HCL. Which environment variable does the provider pick it up from?**

On the Claude API, the Anthropic Terraform provider (`anthropics/anthropic`, in beta) takes the required `organization_id` only from the provider block. To keep the value out of your files, declare a Terraform variable and hand it to the block:

```hcl
variable "organization_id" {
  type = string
}

provider "anthropic" {
  organization_id = var.organization_id
}
```

Then supply the value through the environment variable `TF_VAR_organization_id`, which fills that declared variable. The value is your organization's UUID, shown on the Organization settings page of the Claude Console. Both pieces are needed: the environment variable sets the Terraform variable, and the `organization_id = var.organization_id` line passes it to the provider.